A user who doesn't know how much of a repository to scan, or how hard, can answer "I don't know" to any question from the Claude Security plugin for Claude Code, and that answer resolves to a sensible default. The questions concern scope (how much of the tree is examined) and effort (how much work is done there). They are concrete and state each option's cost because the plugin has already checked the tree's size, the directories with real code, the branch and any diff. Its final choice is announced before scanning begins.